**A conversation about waiting forever on `requires_action`**

Two engineers are looking at a TypeScript client for Claude Managed Agents whose sessions run on a self-hosted sandbox, where their own worker host claims and executes work items.

*Priya:* The loop has sat here for ages. The last event was `session.status_idle` with `stop_reason.type` set to `requires_action`, and we hit `continue`.

*Tomasz:* Normally that is correct. That stop reason means the agent is blocked on us: it wants a client-side event, such as a tool confirmation or a custom tool result. What is it asking for?

*Priya:* I can't find a request.

*Tomasz:* Look for three event types that we haven't answered: an `agent.tool_use` or `agent.mcp_tool_use` whose `evaluated_permission` is `'ask'`, or an `agent.custom_tool_use`.

*Priya:* None of them is pending.

*Tomasz:* Then we are in the self-hosted exception. A `requires_action` idle with nothing to answer means that the worker failed the work item it claimed. Waiting won't change that, so our `continue` never ends.

*Priya:* Why did we see no error?

*Tomasz:* The usual cause is a memory-store mount error, and that is logged only on the worker host. We have to read the logs there.

*Priya:* And after that?

*Tomasz:* There are three steps, in order. The client surfaces the condition instead of looping, we repair the host, and then we send `user.interrupt`, which puts the work back in the queue.

```ts
await client.beta.sessions.events.send(session.id, {
  events: [{ type: 'user.interrupt' }],
})
```

*Priya:* I'll add the pending-call check ahead of the `continue`, and raise an alert when it finds nothing.